**Q: I was about to write a regex that pulls footnote markers out of Claude's reply text for my RAG app in Go. Is that how I find what it cited from my search results?**

Skip the regex. When Claude answers from `search_result` blocks (content blocks holding passages you retrieved), the Anthropic Go SDK gives you the cited text in a dedicated field: `Citations`, on each `TextBlock` in the response. Loop over the content of the Claude API response and read that field block by block:

```go
for _, block := range response.Content {
    switch variant := block.AsAny().(type) {
    case anthropic.TextBlock:
        fmt.Println(variant.Text)
        fmt.Printf("%+v\n", variant.Citations)
    }
}
```

On the request side, enable citations on the `anthropic.SearchResultBlockParam` with `Citations: anthropic.CitationsConfigParam{Enabled: anthropic.Bool(true)}`.